**Turning off 1M context through a gateway policy**

*I assumed I could silently switch off the 1M context window from our Claude apps gateway. How do I do it?*

You can switch it off, but not silently. Add this variable to the managed policy's `env` block:

```yaml
managed:
  policies:
    - match: {}
      cli:
        env:
          CLAUDE_CODE_DISABLE_1M_CONTEXT: "1"
```

Claude Code then treats every model as having a 200K window. In interactive sessions, each developer has to approve the variable in the security approval dialog before it takes effect.

If your goal is only to have terminal sessions compact at the 200K boundary, set `CLAUDE_CODE_AUTO_COMPACT_WINDOW: "200000"` in the `env` block instead. Claude Code applies that one without showing the dialog.